**Letting Claude tap through an iPhone app**

Marco builds an iPhone app and describes each screen to Claude after running the app himself. In Code, the embedded Claude Code interface of Claude Desktop on third-party (3P), the iOS Simulator feature does this work directly.

His administrator sets `iosSimulatorEnabled` to `true`; the key is off by default. Code then shows the **iOS Simulator** pane, and Claude gets tools that build iOS apps, launch them in the simulator, and tap and type in them. It works on Macs with macOS 15 or later and Xcode.

These tools run outside the sandbox that Claude Desktop turns on, so `allowedEgressHosts`, `allowedWorkspaceFolders`, and `blockReadsOutsideWorkingDirectories` don't limit them. A build runs the project's own scripts, and the simulator uses the Mac's network and can open files in the user's home folder.